Quoting a job at a 3D-printing shop takes two steps that the owner's nephew wants an agent to handle: run a command-line script that estimates print time, then look up the order using tools that an outside vendor supplies. He has begun writing a small program to shuttle commands back and forth.

Claude Managed Agents, currently in beta, covers the steps with two different mechanisms. Shell commands go through the built-in Bash tool, which executes them in the sandbox where the session runs, so the estimate script belongs there. Tools from external providers are reached through MCP servers, which connect the agent to those providers, so the vendor lookup goes that way, provided the vendor's tools are offered through one.

Tools and MCP servers are both part of the agent definition, alongside the model, system prompt and skills.